**Four mistakes to avoid when registering middleware in the Anthropic SDK**

Middleware is code that the Anthropic SDK runs before a request is sent and after its response arrives. These four mistakes concern how it is attached to a client.

**1. Closing the copy from `with_middleware()` (Python).** `client.with_middleware()` returns a copy of the client. That copy has no HTTP client of its own and shares the one belonging to the original, so it must not be closed.

**2. Passing a list to `with_middleware()` (Python).** The constructor takes a list, but `with_middleware()` takes each middleware as its own argument:

```python
client = Anthropic(middleware=[first, second])   # a list
scoped = client.with_middleware(third, fourth)   # separate arguments
```

In `scoped`, the client's `first` and `second` come first, and the added `third` and `fourth` come last.

**3. Giving `AsyncAnthropic` a synchronous function (Python).** This client accepts only async middleware. Declare it with `async def`, forward the request with `await call_next(request)`, and annotate it with `AsyncCallNext` and `AsyncAPIResponse`.

**4. Carrying one language's syntax into another.** Several middleware are all passed when the client is created, and the spelling differs:

- Python: `middleware=[first, second]`
- TypeScript and Ruby: `middleware: [first, second]`
- PHP: `'middleware' => [$first, $second]`
- C#: `Handlers = [first, second]`
- Go: `option.WithMiddleware(first, second)`
- Java: `.addInterceptor(first).addInterceptor(second)`
- Rust: `.middleware(first).middleware(second)`

C# and Java are the two whose registration syntax does not contain the word "middleware".